Setting up scheduled record-keeping for his sign-making shop, Bram assumes that every morning must be best. He speaks with only a handful of customers in a typical week, though.

The crm-autopilot skill in Anthropic's small-business plugin advises otherwise for standing mode, its scheduled CRM sweep. It says daily is usually too often, because there isn't enough new activity and the report becomes noise the owner stops opening. Twice a week or weekly fits most businesses, matched to how often the owner actually talks to customers.

The skill has Claude ask about cadence once at setup and then leave it alone, using this wording:

```
Weekly on Monday, or twice a week? Weekly works for most people — daily
ends up being a lot of empty reports.
```

Bram can pick weekly to match his pace of customer conversations.